**The `claude_args` input**

`claude_args` is the input of the Claude Code GitHub Action that passes CLI arguments from the workflow file. Two examples are `--model`, which selects the model for the run, and `--allowedTools`, which allows the tools it names. Several arguments can be written as a multi-line YAML value under `with:`.

```yaml
claude_args: |
  --model claude-opus-5-5
  --allowedTools "mcp__github__list_commits,mcp__github__list_issues"
```